Claude in Academy, the Team and Enterprise setting that enables Claude inside Claude Academy, has no separate charge and doesn't add or use up seats. A question asked there counts toward the user's normal Claude usage, the same as a chat message. Usage-based Enterprise plans bill these questions as usage, just like chat. On Team and seat-based Enterprise plans, existing monthly spend limits apply if the organization has usage credits turned on.